**One rule for thinking blocks across all our retry paths?**

*We have a few ways of retrying Claude refusals and want a single policy for old `thinking` and `redacted_thinking` blocks. Always delete?*

"Always delete" breaks one path. The handling depends on the kind of retry:

- With server-side or client-side fallback, the blocks are handled for you.
- With your own retry that sends a credit token to redeem fallback credit, the blocks must go back unchanged. Removing them fails the token's match.
- With your own retry and no token, keeping and removing are both allowed. Keep them when the fallback model can read them.

Leaving the blocks unchanged therefore works for both hand-written cases. The Claude API drops any block that the model can't read, without an error or a charge.